**Availability of sensitivity label blocking in Claude**

Sensitivity label blocking lets an organization stop Claude, on a best-effort basis, from reading Microsoft 365 files and email that carry chosen Microsoft Purview sensitivity labels. When Anthropic announced it on November 18, 2026, the public beta was rolling out gradually on Enterprise plans, which meant some organizations would get it later than others. Anthropic also said that some organizations can't use it, including those with HIPAA-ready configurations.